**Q: In a HIPAA organization, is Claude Science code stuck on Anthropic's servers, or can our scientists use their own machines?**

They can use their own machines if an Owner allows it. In a HIPAA organization that has set up Claude Science, the beta research toolset in Claude, an Owner can let members run code on their own computers and over SSH.

Claude Science remains not HIPAA eligible and isn't covered under your Business Associate Agreement (BAA). It is turned on at the organization's own risk, protected health information (PHI) must be kept out of it, and access should go only to members who don't use PHI in Claude.